Evaluating an agent on real traffic starts with a record of what it did, and OpenTelemetry traces from the Claude API and the Anthropic SDK supply that record, one trace per request. A developer with this goal can shortlist the Anthropic partners whose descriptions include evaluation. There are five among the 19: Splunk, Langfuse, Databricks, Arize AI and Amazon CloudWatch Omni. The shortlist reflects descriptions only, since any platform that accepts the OpenTelemetry Protocol (OTLP) can receive Claude traces.